`$.command.run` lets a Claude Code mod test invoke one of the mod's commands. It takes the command name and its arguments, and the reply from the command's hook is read from the `text` field of the result. This TypeScript test code runs the `/tally` command of the `first-mod` example after two tool calls have been fired:

```typescript
const answer = await $.command.run({ command: 'tally', args: '' })
expect(answer.text).toBe('Claude has made 2 tool calls since this mod loaded')
```